# Case study: an outage caused by revoking a CA after a rollback

This hypothetical case involves a Claude Enterprise MCP tunnel on Docker Compose with a first host and an added host. The rules apply to research preview tunnels only on release 3.0.0 or later.

**Sequence.** The team replaced certificate authority (CA) A with CA B, then went back to A. The first host printed A's fingerprint. Since an added host uses its first host's CA, the team listed only A as in use and had an Owner revoke B. The added host's proxy was still serving a certificate from B, and requests failed at once.

**Why it failed.** Revoking a CA that is still used breaks requests immediately, and they stay broken until an Owner adds the CA again or it is replaced. After a return to the old CA, a proxy on any host, added hosts included, might still serve a certificate from the new one. The team had two correct options: put B's fingerprint on the in-use list, or complete the return to A on each host first. With B listed, both non-revoked entries under **Certificates** would have matched the list, and nothing would have been revoked.

**Other gaps found.**

- A stopped Helm install of the same tunnel was never inventoried. Stopped installs count, as do installs sharing a cluster or host. Helm fingerprints are printed with each install's own name and cluster context; Docker Compose ones from each deployment directory.
- No tool call test was run. Revocation requires that no replacement is under way and that each install passes that test on the CA that stays. The stopped install, serving no requests, is exempt, as is one with a revoked or expired CA, but such an install's CA remains listed.